A script sometimes needs Claude Code to perform its initialization and exit without ever opening a conversation. One launch does that: it fires the `Setup` hook event and also runs `SessionStart` hooks with the `startup` matcher, then ends the process. Expect both kinds of hooks to run on such a launch, not only the `Setup` ones. The command that behaves this way is `claude --init-only`.